Organisers of a music festival have an agent draft stage schedules, and the developer caps the listening loop at ten minutes for lack of a better signal that the job is over. Claude Managed Agents provides that signal in the session's events. A streaming loop in the PHP SDK has two exit conditions. The first is a `session.status_idle` event whose stop reason is anything other than `requires_action`, the reason meaning the session is waiting on the client. The second is `session.status_terminated`, which always ends the loop.

```php
foreach ($stream as $event) {
    // handle messages and paused tool calls here
    if ($event->type === 'session.status_idle' && $event->stopReason->type !== 'requires_action') {
        break;
    }
    if ($event->type === 'session.status_terminated') {
        break;
    }
}
$stream->close();
```

`$stream` is the return value of `$client->beta->sessions->events->streamStream()`, and it is closed after either exit.